**Q: I'm new to Claude Code and a bit nervous about hand-editing JSON. Is there an easier way to choose my advisor model? I sometimes connect from a Remote Control client too, if that matters.**

Run `/advisor`. It opens a picker showing your current choice, the models that can advise, and a **No advisor** option. Claude Code writes your pick to the `advisorModel` key in `~/.claude/settings.json`, so you don't usually edit that key yourself. The key names the model that answers when Claude calls the server-side advisor tool.

Remote Control does matter. A pick made from a Remote Control client, or in a session attached to a remote worker, lasts for that session only and leaves `advisorModel` unchanged. Also keep in mind that the advisor is deprecated and turns off starting in January 2027.